One command, every kind of component, or nothing but skills: an author choosing the shape of a Claude Code plugin has a documented pattern for each of these three cases. They are called the minimal plugin, the full-featured plugin and the skill-focused plugin, and what all three share is a manifest file at `.claude-plugin/plugin.json`. Anthropic presents them as common patterns in its plugin-structure skill, which belongs to the plugin-dev plugin in the claude-plugins-official repository.